**Q: The Plaud plugin for Claude has five tools, right? What are they called?**

Correct, there are five. Plaud is the Claude marketplace plugin that connects Plaud AI voice recordings to Claude, and its listing names these tools:

- `list_files`
- `get_file`
- `get_note`
- `get_transcript`
- `get_current_user`

One name begins with `list_` and the other four begin with `get_`. The names refer to files, a note, a transcript and the current user. All five appear under the "Tools" heading on the plugin's page at claude.com/marketplace/plugins/plaud.